Printing the CA fingerprint is the engineer's first step in checking a Claude Enterprise MCP tunnel's certificates after a token leak. It identifies the certificate authority (CA) in use, and it is repeated for each install of the tunnel, including stopped installs and any that share a cluster or host. On Helm, use each install's own name and cluster context. On Docker Compose, use its own deployment directory. An added host uses the CA of its first host.